`fallback` blocks mark model handovers in Claude API responses under server-side fallback, the beta that retries a refused request on another model. A response without them is ambiguous. Either the requested model answered, leaving no `fallback_message` entry in `usage.iterations`, or sticky routing sent the conversation's turn straight to a fallback model that had answered earlier. That second case shows a `fallback_message` entry and no entry for the requested model. The `fallback_message` entry is therefore the signal that a fallback model ran, while the top-level `model` names whichever model produced the returned message.